Ninety idle seconds sit between two stages of an app-review summarizer. The mobile studio's developer sees that the gap follows her own tool call and concludes that her database lookup is to blame.

Her conclusion may be wrong. The job is a run of a dynamic workflow, the plan that an agent writes in Claude Managed Agents (beta). Timings in the run's events show when each phase and thread ran. They do not show what the workflow made those phases and threads wait for, so an apparent cause can be a coincidence of order.

Before touching the agent or even her own code, she reads the phases in `workflow_run.created`, each thread's first input and any workflow-defined `system`, all without a paid turn. Next she asks the agent, in a paid turn, to print the workflow. A change made without it is an inference from events and threads.